A city permit office's review program shows building plans in a viewer pane, and an agent on Claude Opus 5.5 keeps getting stuck on the first page. It asks to scroll down, the next screenshot looks identical, and it asks again. The developer considers writing code to drag the scrollbar by hand.

A simpler route exists within Claude's computer use tool (`computer_toolset_20260801`), which gives Claude mouse and keyboard control of a desktop. Its scroll action takes a direction (up, down, left, or right) and a specified amount, but in some applications scrolling doesn't take effect. Keyboard alternatives such as Page Down can help there.

The developer adds a line to the prompt telling Claude to press Page Down when a scroll leaves the view unchanged. The toolset's `key` member accepts an optional `repeat` count from 1 to 100, so his handler must honor `repeat` or the key is pressed only once.